**Migrating sandboxes in the middle of a product upgrade**

Sometimes a GKE sandbox migration to `v1beta1` overlaps with an upgrade of self-hosted Claude Managed Agents itself. In that case, testing a new and an older session has to wait until one part of the upgrade is finished. Look for sandbox charts that weren't switched and weren't reinstalled, because those need the `helm upgrade` from that part. The part to finish in the upgrade guide is called "Start the new release".